**Checking tasks at the moment Claude Code creates them**

Some teams want every task title to follow one pattern, want no task to exist without a description, or want particular tasks refused outright. Claude Code supports these rules with a hook, meaning a handler that runs automatically at a lifecycle event. The right moment is when the `TaskCreate` tool is making the task, and the event that fires then is named `TaskCreated`.